**Q: A teammate lost the secret for one of our Claude API keys, but I still have the key's ID. I can pull the secret back out through the Admin API, right?**

A: No. The Admin API's Retrieve API Key endpoint never returns a key's secret value. It looks up a single API key in your organization by its ID and returns information about that key:

```
GET /v1/organizations/api_keys/{api_key_id}
```

Calling it requires an Admin API key, and the endpoint is intended for programmatic key management. The ID is enough to fetch information about your teammate's key, but the secret will not be part of the response.